A phone-repair chain's developer selects the company's AWS KMS key for a workspace, clicks **Save**, and is about to close the ticket for the diagnostics assistant. The workspace is on Claude Platform on AWS, and she is attaching a customer-managed encryption key (CMEK) on the Claude Console's Data retention page.

**Save** is not the last click. She then selects a checkbox confirming that she has read the CMEK documentation and clicks **Confirm**. This is the time to recheck the workspace and key, because the attachment can't be undone: the key can't be removed or replaced later.

Two signs follow. The Console shows **Workspace settings updated.** Once the key takes effect, CloudTrail records the calls made to it. She can note the first in the ticket immediately and look for the second after the key is in effect.